**Q: We use Vertex AI with Claude for M365. I heard Google's auth code can end up in Anthropic's server logs. Does that let someone get a token for our account?**

Not with the code alone. During a Vertex AI sign-in, Claude for M365 has Google's one-time authorization code returned to `pivot.claude.ai` in the query string, and request logs there can record it. Turning that code into a token also requires your organization's OAuth client secret.

For that reason, leave the client secret out of the query string of the manifest URL, the address Office opens to load the add-in. A credential placed there reaches `pivot.claude.ai` each time the add-in loads, and the server's request logs record it.